A todo progress display built on the Python Agent SDK stays empty when the session has no task-tracking tools, because no `tool_use` blocks for them reach the stream. That is the default in Claude Code v2.1.268 and later for every model other than Claude Opus 4.7, Claude Sonnet 4.6, Claude Haiku 4.5 and earlier ones, including model IDs that Claude Code doesn't recognize. One way to turn the tools on is an environment variable in the options given to `query()`, named `CLAUDE_CODE_ENABLE_TODO_TOOLS`.

```python
async for message in query(
    prompt=prompt,
    options=ClaudeAgentOptions(max_turns=20, permission_mode="acceptEdits", env={"CLAUDE_CODE_ENABLE_TODO_TOOLS": "1"}),
):
    ...
```